Queued commands and queued `!` shell commands in Claude Code wait until the current turn is over. A `!` shell command is input prefixed with `!`, such as `! npm test`, that runs directly without going through Claude. When the turn ends, Claude Code runs the held entries one at a time, keeping the order in which you queued them. Ordinary messages behave differently, since they can reach Claude mid-turn once running tool calls finish. Some commands, such as `/status`, are never queued because Claude Code runs them as soon as you send them.